A systems administrator is setting up log rotation on a sandbox host and wonders whether the record file of openshell-policy, the reference in anthropics/claude-quickstarts, can join the rotation. It must not. A stop, which keeps sessions from being served, is an entry in that ledger and is only as good as the file it sits in. A missing ledger reads as "nothing is stopped", since a new host looks the same, so the file must never be rotated or moved.

Two safeguards keep stops in the right file. Every `agentpolicy` command refuses to run without a config file, because defaults would put the stop in a ledger no dispatcher reads. `stop`, `resume` and `status` also print the ledger's path. The architecture document lists the real fix as an open point: a separate store for stops that fails closed once it has existed.